An exception thrown by your own tool code is not hidden by the TypeScript loop that follows dynamic workflow runs in Claude Managed Agents (beta), because `callTool` is awaited before the `try` begins. Inside the `try` is just the send of the tool's answer. Its `catch` rethrows everything except a bad request, identified as `Anthropic.BadRequestError` (Python catches `anthropic.BadRequestError`):

```typescript
const result = await callTool(event.name, event.input);
try {
  await client.beta.sessions.events.send(session.id, {
    events: [{
      type: "user.custom_tool_result",
      custom_tool_use_id: event.id,
      content: [{ type: "text", text: result }],
    }],
  });
} catch (error) {
  if (!(error instanceof Anthropic.BadRequestError)) throw error;
  console.log(`Answer to ${event.name} refused: ${error.message}`);
}
```